The MCP authorization specification covers client-to-server authorization only, as Model Context Protocol proposal SEP-1036 (created 2025-07-22) points out. It does not cover server-to-third-party authorization, even though MCP servers often need to access third-party APIs on behalf of users. The MCP Security Best Practices document also explicitly forbids token passthrough. Together these leave a server needing a secure mechanism for external OAuth flows, and SEP-1036 supplies one in URL mode elicitation, where the user is directed to a URL in the browser, outside the MCP client.